The example abbreviation list in Step 4 of Anthropic's clinical trial protocol skill (GitHub repository `anthropics/life-sciences`) contains clinical and laboratory terms. ALT is Alanine Aminotransferase, AST is Aspartate Aminotransferase, and ANC is Absolute Neutrophil Count. CrCl expands to Creatinine Clearance and LVEF to Left Ventricular Ejection Fraction. QTc means Corrected QT Interval, ULN means Upper Limit of Normal, and WOCBP means Women of Childbearing Potential. The skill presents them as examples, with the final list to be generated for the specific protocol.